**I'm new to the Agent SDK and building a small dashboard in TypeScript. When Claude launches a workflow, where can I get a name and a short blurb to show, and can I see what the subagents did?**

All three come from the `WorkflowOutput` object that the `Workflow` tool returns. `workflowName` carries the `meta.name` value from the workflow script, `summary` is a single line describing what the workflow does, and `transcriptDir` is the directory that subagent transcripts are written to while the run executes. Each field is optional, so give your dashboard a fallback:

```typescript
// output is a WorkflowOutput
const title = output.workflowName ?? output.taskId;
const blurb = output.summary ?? "";
```

Note that `summary` describes the workflow and not its outcome. The final result arrives later as a task completion.